# On-call runbook: triage order for a prompt cache alert on the Claude API

An alert on the response `usage` fields has fired. Two fields matter: `cache_read_input_tokens` (tokens served from cache) and `cache_creation_input_tokens` (tokens written to it).

**Step 1: classify the alert.** Zero reads on repeated requests with supposedly identical prefixes mean a silent invalidator, something that alters the prefix without causing an error; go to step 4. Writes close to the full conversation size on every request have three possible causes; continue with step 2.

**Step 2: check the model.** Find out whether thinking is enabled and whether the model is one that strips thinking blocks from prior turns. If both hold, the invalidation happens on the server. A payload diff and cache diagnostics will both fail to localize it.

**Step 3: check the turn shape.** Count the positions that one turn appends, treating a run of parallel tool calls as a single position. More than 20 pushes the previous cache entry out of the 20-block lookback window. Every request then rewrites the whole conversation although the payloads match byte for byte, so the comparison tools have nothing to show.

**Step 4: find the changed bytes.** With steps 2 and 3 ruled out, the remaining explanation for full-size writes is a prefix that gets rewritten upstream of the `cache_control` breakpoint. Diff the rendered prompt bytes of two requests, or use cache diagnostics, the opt-in server-side comparison, where the platform offers it.

**Why `usage` cannot finish the job.** A read can land only where an earlier request wrote a breakpoint. When the prefix breaks, reads collapse, often to zero, which reveals the break and not its location.